In sessions that Claude Code streams to claude.ai, cloud sessions being one example, it records timings for uploading the turn's first stream event. Other sessions have no such timings, and an app reading results from `query()` in the TypeScript Agent SDK won't find them there. The `SDKResultMessage` type still declares three optional fields for them, supported from Agent SDK v0.3.260: `first_stream_post_ms`, `first_stream_post_ack_ms` and `first_stream_post_wall_ms`.